`get_weather` and `get_time` form a tool pair for testing parallel tool calls with the Claude API Python SDK. Each has a `name`, `description` and `input_schema`; the first requires the string `location`, the second the string `timezone`. The request below should make `claude-opus-5-6` call several tools in one response. Set `ANTHROPIC_API_KEY` in the environment before running it.

```python
client = Anthropic()

tools = [
    {
        "name": "get_weather",
        "description": "Get the current weather in a given location",
        "input_schema": {
            "type": "object",
            "properties": {
                "location": {
                    "type": "string",
                    "description": "The city and state, e.g. San Francisco, CA",
                }
            },
            "required": ["location"],
        },
    },
    {
        "name": "get_time",
        "description": "Get the current time in a given timezone",
        "input_schema": {
            "type": "object",
            "properties": {
                "timezone": {
                    "type": "string",
                    "description": "The timezone, e.g. America/New_York",
                }
            },
            "required": ["timezone"],
        },
    },
]

messages = [
    {
        "role": "user",
        "content": "What's the weather in SF and NYC, and what time is it there?",
    }
]

response = client.messages.create(
    model="claude-opus-5-6", max_tokens=1024, messages=messages, tools=tools
)
```